Sofia, a support operations engineer, wrote an uploader for her team's plugin. It attaches every file to the form, but the server behaves as though nothing was sent. Her form parts are named `files`.

The name is the problem. When uploading a version through the Claude Enterprise Plugins API (`POST /v1/organizations/plugins/{plugin_id}/versions`), every file part has to be named `files[]`, with the square brackets. A part called plain `files` is not read.

With cURL the pattern is:

```bash
-F 'files[]=@SKILL.md;filename=skills/review-pr/SKILL.md'
```

The text after `@` is the local file, and `filename=` sets the file's path within the Plugin. Sofia renames each part in her uploader to `files[]`. The same part name applies if she sends one `.zip` or `.plugin` archive in place of individual files.